Knowing where to start reviewing a competitor teardown drafted in Claude Cowork gets easier when the prompt includes the words "flag anything you're not confident about." Getting the draft to follow a preferred structure and voice takes a different step, which is placing an example the user likes in the folder Claude works from. Claude Academy lists these as two practices for a better heuristic audit draft: flagging uncertainty and adding an example to match.